Consistently low scores in a subject earn it more attention in the claude-for-legal law-student plugin. Claude is instructed to promote that subject in the `priority` and `weekly_hours` fields of its entry in the plan file, and to flag its weak subtopics for the next session scheduled on it. The instruction comes from the study-plan skill and applies when any skill detects a stale plan or on the next run of `/law-student:study-plan --update`. A subject entry in `study-plan.yaml` looks like this:

```yaml
subjects:
  evidence:
    priority: high  # weak
    weekly_hours: 5
    methods: [mbe, flashcards, essay]
```